The investment-proposal skill in Anthropic's anthropics/financial-services repository has a Customization step, the third in its workflow, that gives Claude four instructions. Match the tone to the prospect, whether a corporate executive, small business owner or retiree. If the prospect holds a concentrated stock position, address it directly. If they are comparing the firm to robo-advisors, emphasize the planning and relationship value. If they are price-sensitive, lead with total value and outcomes, not just fees.